Real estate agents, teams and brokerages are the stated audience for one plugin in the Claude marketplace on claude.com. According to its listing, that plugin handles lead and deal work such as updating contacts, texting new leads within minutes and ranking who to call first. It is called Zapier for Real Estate, and its page sits among the marketplace's plugin listings.